**Admin API keys compared with claude.ai users for tagging**

Admin API keys that hold the project tag scopes reach further than people do in claude.ai, where only someone who can edit a project may set its tags. Such a key reads and sets tags on projects throughout its organization, private projects included. Projects that return a `404` error are the exception. A key limited to `write:project_tags` sees tags too, because each request that sets or removes tags returns all of the project's tags. Project tags are in beta in the Claude Admin API.